**My `VOYAGE_API_KEY` is in `.env` and the library is installed. How do I get a working VoyageAI client in Python, and is there an order to follow?**

Import `load_dotenv` from `dotenv`, import `voyageai`, call `load_dotenv()` to load the `.env` file, and then create the client:

```python
from dotenv import load_dotenv
import voyageai

load_dotenv()
client = voyageai.Client()
```

Notice that `voyageai.Client()` is called with no arguments here, and that `load_dotenv()` comes before it, so the `.env` file holding your key has already been loaded. The resulting `client` is what you use to generate text embeddings (numerical representations of meaning) for a RAG pipeline built with the Claude API. VoyageAI handles this step because Anthropic doesn't currently provide embedding generation.